**Glossary for an `anthropic` Python SDK Upgrade**

The terms below come up when a project moves the `anthropic` package, the Python SDK for the Claude API, from a 0.x release to 1.x.

**API version.** A dated identifier that the SDK sends to the Claude API. The SDK's major version determines it: 1.x releases send `2023-06-01`, and 2.x releases send `2026-10-21`.

**Declared requirement.** The `anthropic` entry in a project's dependency manifest. It states what the project asks for, which is not necessarily what an environment contains.

**`httpx2`.** The HTTP library that SDK 1.x is built on. It is a fork of `httpx`, the library behind the 0.x releases, and it is maintained.

**Installed version.** The release that Python actually imports in a given environment. Run this inside the project's environment to see it:

```bash
python -c "import anthropic; print(anthropic.__version__)"
```

Read it alongside the declared requirement, since the two answer different questions.

**`MIGRATION.md`.** The file in the SDK's repository that holds the authoritative list of changes from 0.x to 1.x. Any other upgrade guide yields to it when the two conflict.

**Unverified pin.** A requirement written without first confirming that a matching release has been published. For SDK 1.x, the fallback specifier is `>=1,<2`, and it is meant for cases such as a machine with no network, where the published versions cannot be looked up:

```text
anthropic>=1,<2
```

Whoever writes such a pin should flag it as unverified when reporting the work.